**Q: What evidence did Anthropic give that people have trouble finding financial advice, and how does that relate to Claude for Financial Advisors?**

Anthropic cited EBRI's 2026 Retirement Confidence Survey when it announced Claude for Financial Advisors, its suite of connectors and workflow skills for advisors. In that survey, over four in 10 American workers said they don't know who to go to for good financial or retirement planning advice. Anthropic connected the finding to advisor capacity. Its argument was that time an advisor saves on prep and paperwork can go either to a current client or to a new household that the advisor doesn't yet have capacity to serve.